`agent_toolset_20260401` is the tool type that gives a Claude Managed Agents (beta) agent the built-in toolset, whose tools run automatically in the session sandbox. In the Python SDK it goes in the `tools` list of `client.beta.agents.create()`, together with a `name` and a `model`:

```python
agent = client.beta.agents.create(
    name="Task Runner",
    model="claude-opus-5-6",
    tools=[{"type": "agent_toolset_20260401"}],
)
```

The returned `agent` has an `id` and a `version` that a session refers to later.